**Q: I've loaded my annotated atlas. What preprocessing does it need before scANVI training, and how many genes should I keep?**

In the label transfer workflow of the scvi-tools skill (bio-research plugin, Anthropic's knowledge-work-plugins repository), you store raw counts in a `counts` layer, taken from `adata_ref.raw.X` if it exists and from `adata_ref.X` otherwise. You then select 3000 highly variable genes with the `seurat_v3` flavor on that layer, passing `batch_key="batch"` only when a batch column exists, and subset the data to those genes.

```python
adata_ref.layers["counts"] = adata_ref.raw.X.copy() if adata_ref.raw else adata_ref.X.copy()

sc.pp.highly_variable_genes(
    adata_ref,
    n_top_genes=3000,
    flavor="seurat_v3",
    batch_key="batch" if "batch" in adata_ref.obs else None,
    layer="counts"
)
adata_ref = adata_ref[:, adata_ref.var["highly_variable"]].copy()
```

Here `adata_ref` is the reference atlas and `sc` is scanpy.